# Design note: delegating work in Claude Code with subagents and workflows

Claude Code has three file locations for delegated work, and each exists at project scope (`.claude/`) and global scope (`~/.claude/`).

**One specialist: `agents/*.md`.** Each Markdown file defines a subagent, an assistant with its own prompt and tools that runs in its own context window.

**What the specialist remembers: `agent-memory/<name>/`.** This directory holds persistent memory for subagents. A subagent with `memory: user` in its frontmatter stores knowledge in `~/.claude/agent-memory/` while auto memory is on, and that knowledge persists across projects.

**Many specialists at once: `workflows/*.js`.** A dynamic workflow is a script that orchestrates many subagents. Claude writes it, it is saved from `/workflows`, and the saved workflow then runs as a `/<name>` command.

A subagent definition might read:

```markdown
---
name: reviewer
description: Reviews changes for bugs
memory: user
isolation: worktree
---
Review the changes and report likely bugs.
```

The YAML frontmatter at the top can use these fields: `name`, `description`, `tools`, `disallowedTools`, `model`, `permissionMode`, `maxTurns`, `autoCompactWindow`, `skills`, `mcpServers`, `hooks`, `memory`, `background`, `effort`, `isolation`, `color`, `initialPrompt`, `omitClaudeMd` and `experimental`.

Distribution affects that list. An agent shipped inside a plugin honors only a subset of these fields, so verify the ones you depend on before moving a definition from `.claude/agents/` into a plugin. To share within one repository, commit the project copies of the agent definitions, agent memory and workflows.